A warehouse team uses a Managed Agents session, driven from Rust, to reconcile stock counts. The agent calls a custom tool (a tool that the client runs itself) to query an old inventory database, and each query takes half a minute. During that time nothing prints, and other calls queue up.

The cause is the shape of the event loop. Managed Agents is under `client.beta()` in the Rust SDK, and a session delivers its events over an SSE stream:

```rust
while let Some(event) = stream.try_next().await? {
    // run the tool or ask for approval here, inline
}
```

When the tool or approval runs in the loop body, `try_next()` isn't called again until it finishes. Such a loop answers one call at a time. To keep reading, move the slow work into `tokio::spawn`, or `spawn_blocking` for blocking code.